A tester on a mobile team reports bugs in Slack with clear steps, and then the reports sit for days until a developer has time to pick one up. She bumps old threads to keep them from being forgotten.

Claude Tag, the product that places Claude in Slack channels on Team and Enterprise plans, can fix bugs from such reports: a bug described in the channel comes back as a draft pull request. She mentions `@Claude` in the thread, and Claude posts a checklist there as it works, in an ephemeral sandbox and not on her computer.

This use needs GitHub. Claude Tag starts with no access of its own to external systems, so after launch the team's repository must be granted to the Claude GitHub App.